A detailed formatting prompt gives you more control over Markdown in the output of current Claude models, including Claude 4.6 and later and Claude Haiku 4.5. One version, wrapped in `<avoid_excessive_markdown_and_bullet_points>` tags, asks for flowing prose in complete paragraphs for long-form content. It reserves Markdown primarily for inline code, code blocks and simple `##` and `###` headings, and it tells Claude to avoid bold and italics. Lists are allowed only for truly discrete items or when the user explicitly requests a list or ranking. Depending on the model, a prompt this strict can suppress structure the content needs.